Priya leads a small team that is about to port a Python package to another language. She wants to try her translation rules on a single file first, and her colleagues keep nominating whichever file they happen to like. A worked precedent sits in Anthropic's GitHub repository code-migration-kit-with-claude-code. The folder examples/run1-toml preserves artifacts from the kit's first dogfood run, which migrated the Python library toml 0.10.2 to TypeScript. The note selection.md is headed "Stress-test file selection (criteria, not taste)", and it names encoder.py, 304 lines long, as the chosen file. The note backs the choice with a score rationale: the file exercised the newest rule, covered half of the inventory rows, contained two dead branches and included a dispatch table. These files are run artifacts, not runnable demos, so Priya can read them for the reasoning but cannot execute them as an example.